# Design note: when Claude Code checks `--agents`

`--agents` supplies subagent definitions to the `claude` command. Whether Claude Code examines that value depends on how the session is launched, so a successful start doesn't always show that the value is valid.

## Three launch situations

1. **Safe mode.** With `--safe-mode`, or with the `CLAUDE_CODE_SAFE_MODE` environment variable set, Claude Code ignores `--agents` entirely.
2. **Resuming with inline JSON.** With `--resume` or `--continue`, an inline JSON value isn't checked, and the session starts.
3. **A value from a file.** A JSON file, which `--agents` accepts together with `--print`, is checked on every launch, including resumed ones.

To test an inline definition, use a fresh launch outside safe mode, without `--resume` or `--continue`.

## How the check proceeds

Validation is a sequence of three stages that ends at the first failure:

1. **Parsing.** A value that begins with `{` but isn't parseable JSON, or file contents that don't parse, yields one `invalid JSON:` line carrying the parser's own message.
2. **Schema.** A definition that doesn't match the schema for CLI-defined subagents yields one line for each problem.
3. **Names.** An agent name that starts with `-` yields `<name>: agent names must not start with '-'`.

Because later stages don't run after a failure, the output of one attempt is not a full inventory. Suppose a file has a schema mistake and also defines an agent called `-review`. The first run reports the schema mistake only, and the name is reported after that mistake is fixed.

## Output limit

The report is capped at 20 problem lines. Beyond that, Claude Code shows the first 20 and summarizes the remainder as `…and N more`. A configuration with 26 problem lines ends with `…and 6 more`.